Two friends compare notes after registering Azure keys with Claude. One builds a trivia-night question writer on the Claude API, and the other administers Claude Enterprise for a bicycle frame factory. The factory admin never saw **Connected** and worries that he skipped something.

Nothing was skipped, because each product reports the check on a customer-managed encryption key (CMEK) from Azure Key Vault in its own way.

On Claude Platform, you click **Verify** next to the key in the **Encryption keys** list of the Claude Console. A passing check shows **Connected**, and a failing one shows **Connection failed**.

On Claude Enterprise, the check follows the click on **Add** and can take up to 30 seconds. Success reads **Encryption key configured.**, after which you click **Done**. Failure reads **The encryption key couldn't be added.**, which means finding the cause and retrying. A successful add on Claude Enterprise is permanent.